Ten minutes before a one-on-one, a business development manager at an edtech company wants a short brief on the rep she is about to meet. The 1:1 prep in the Common Room plugin's manager-report skill (Anthropic's knowledge-work-plugins repository) builds it.

Claude reuses the rep's rows from the team snapshot if it has one, or runs the snapshot steps with `memberIds: [rep]`. It pulls an 8-week trend, fills missing weeks with 0 and lists them oldest first. Top plays come from `records` by `["segment"]` with `repMetrics: ["recordsActioned"]` over the last 4 weeks.

The brief shows the rep's numbers beside their previous period, the trend in one line, top plays, five recent actions with names and titles, the coaching flags that apply, and 2–3 talking points drawn from the numbers.